A filing clerk sees that a court has bounced a submission and faces a long hunt through the job record and the court's rules to learn why. ABC Legal, a U.S.-based legal document delivery company, handles that hunt with the eFiling Rejection Diagnoser, one of the agents in its Claude Managed Agents fleet. As Anthropic's August 2026 customer story describes it, the agent fires automatically when a court rejects a filing, so nobody has to start it. It reads the job details, checks the court's rules and posts a diagnosis to Slack in about a minute. The same work used to consume hours of an employee's day.